**Giving a finance lead billing control without making her an Owner**

Marta handles vendor payments at a logistics company. Whenever the card on the company's Claude Enterprise plan needs replacing, she has to ask an Owner, and someone has suggested promoting her to Owner to end the back-and-forth.

Admin permissions in a custom role solve this more narrowly. They give a member access to specific administrative areas, such as billing or privacy, without the Owner role. An Owner opens Organization settings > Roles, sets Billing on the role's Permissions tab, and assigns the role to Marta's group.

Marta's own role must also be set to "Custom," because admin permissions apply only to those members. If she stays a User, nothing changes for her: members with the User, Admin, Owner, or Primary Owner roles keep the access those roles grant.